# The error came back one turn later

One request to `claude-opus-5-6` went through after you asked the Claude API to drop invalid thinking, and the following request, sent without that option, failed again with "The block is bound to a different conversation." The API kept no record of your choice, and the change is still in the history. The same holds for a conversation reloaded from storage after a code fix. Keep `thinking.block_binding.prefix_mismatch_behavior` set to `"drop_block"`, with beta header `thinking-binding-controls-2026-08-01`, on each subsequent request in that conversation, and persist the setting with it.